Advice that gets cut off at the advisor tool's per-call output cap is flagged in two places in the beta Messages API of Claude Platform. The worker model, which reads the advice, finds a truncation note at the end of the text, and in redacted mode that note travels within the encrypted blob. The block returned for the `advisor_20260301` call, either `advisor_result` or `advisor_redacted_result`, marks hitting the tool's `max_tokens` limit with `stop_reason='max_tokens'`.